No file should change in a choir's shared sheet-music folder until the librarian agrees, so the developer of the organising agent needs a hard stop before each edit. The `always_ask` permission policy in Claude Managed Agents provides it. Set on a built-in tool of `agent_toolset_20260401`, it looks like this:

```json
{ "name": "edit", "permission_policy": { "type": "always_ask" } }
```

When the agent calls that tool, the session emits `session.status_idle` with `stop_reason.type: requires_action` and stays paused until the client sends a `user.tool_confirmation` event. The app can show the librarian the request at that point. MCP toolsets, which expose connected MCP servers, use `always_ask` by default; the agent toolset defaults to `always_allow`, so there it must be set. With async tools, only the call that asks for confirmation waits, and `session.status_idle` might not come.